**Q: I turned on Resumable Messages and can't find the partial thinking block or its signature anywhere in `content`. Bug?**

It's expected behavior. When Resumable Messages is on in the Claude API, a `thinking` block that Claude hasn't finished is left out of `content` altogether. No signature exists for it, and it can't be sent back in a later request.

That leaves a single way forward: the token continues the unfinished block, and nothing else does. Code that looks in `content` for a half-finished block to store and replay should rely on the token for this case.